Writing SMS, RCS, push and email content, setting up campaigns and message groups, and scheduling, pausing or resuming sends all fall under one feature area, Campaigns, in the Attentive MCP server. This server is the Claude marketplace plugin that connects an Attentive account to Claude and other AI assistants. It instructs the assistant to request confirmation before scheduling sends, and the channels on offer depend on the user's account.